JSON outputs, set through `output_config.format` on the Claude API, affect the bill in two ways. First, Claude automatically receives an additional system prompt that explains the output format. That prompt raises the input token count slightly and costs tokens like any other system prompt. Second, a request might still be billed in the rare case when Claude isn't able to match the schema. Both effects belong in a budget for structured outputs work such as data extraction or sorting content into categories.